**Limiting what a cloud session can reach**

A team using Claude Code cloud sessions in an Anthropic-hosted environment might want a session cut off from the network, or able to contact just a chosen list of domains. Both configurations are possible. With no changes made, the virtual machine (VM) that runs the session already has limited rather than open access. These options make up the network access controls of Anthropic-hosted cloud environments.